Inspecting, querying, analyzing and updating private workspace data through Claude is the job that the Claude marketplace listing assigns to the Zite plugin. The workspace in question is the user's own in Zite. In the listing's words, the plugin "helps users inspect, query, analyze, and update their private workspace data through Claude, including databases, tables, fields, records, and aggregations."